A procurement analyst named Devon keeps a register of the software his university department uses. One column records whether each feature is fully released and since when. A colleague mentions that Claude's two ways of working have been merged into one, and Devon needs a status and a date for that row.

The feature is unified Claude, which brings chat and Claude Cowork together. According to Anthropic's Claude changelog, it has been generally available since October 23. Devon enters "generally available" as the status and October 23 as the date.

He keeps that date apart from a second event. The changelog entry titled "Unified Claude default-on for Enterprise" announces that the feature is now on by default for eligible existing Claude Enterprise organizations. October 23 marks general availability, and the entry mentions it as background to the change of default.